**Q: `grant_required` vs `organization_not_eligible`: same thing?**

They're different, though both concern your organization and not the bucket details you sent. Either can appear in `error.details.error_code` when you register an External Storage, Anthropic's record of your bucket, through the Admin API for customer-owned storage in Enterprise Frontier Safeguards (beta).

`grant_required` means that Anthropic hasn't approved your organization to use customer-owned storage. `organization_not_eligible` means that Anthropic doesn't offer customer-owned storage to your organization. For the second code, read the error's `message`: it either explains why or asks you to contact your Anthropic account team.